`TF_VAR_organization_id` is an environment variable that can supply the organization ID to the Anthropic Terraform provider (beta). On the Claude API, `organization_id` is mandatory and only the provider block sets it, so the value travels through a declared variable:

```hcl
variable "organization_id" {
  type = string
}

provider "anthropic" {
  organization_id = var.organization_id
}
```

The value is a UUID. Find it on the Organization settings page of the Claude Console, or in the output of the Anthropic CLI command `ant auth status` after logging in.